**I keep seeing "tenant scope" come up around Anthropic's Small Business plugin. What could actually go wrong without it?**

The tenant-scope rules describe one concrete failure that they are meant to prevent. The plugin's `grant-rfp-writer` skill has no opportunity-feed connector, so it falls back to Google Drive, and the Drive attached to the session belongs to a different company. The skill then reads the confidential project notes of that other company (the other tenant) and treats them as the owner's past performance. The risk exists because nothing in the connector says whose Drive it is. The plugin's four tenant-scope rules, kept in `small-business/shared/tenant-scope.md`, start from the position that a connected document store is not the owner's by default.